# Scopes in Claude Tag

Claude Tag, the second generation of the Claude app in Slack, organizes its settings by scope. A scope is a level that a setting can target, and there are three. The widest is all of Slack, represented by the **Slack** page, which is the organization-wide root. The middle level is a single Slack workspace. The narrowest is a single channel, which can be public or private.

Settings pass from wider scopes to narrower ones. A channel receives the settings of its workspace and adds whatever has been configured on the channel itself. An instruction placed on a workspace therefore reaches the channels in that workspace without being entered again for each one.

Each scope has a page of its own in Claude Tag admin settings. All of Slack, every workspace, and every channel can be opened from the **Channels** tab under **Claude's access**. Four kinds of things are added on those pages: bundles, connectors, plugins, and instructions. A bundle is a named set of connectors, repositories, allowed domains, plugins, and instructions for one kind of work, and a connector is a service that Claude Tag reaches with a credential of its own. The person adding them is either an Owner or a Claude Tag admin, a member whose custom role includes the **Claude Tag Admin** permission, which is available on the Enterprise plan.

Plugins, the packages of skills that teach Claude a tool or a process, can reach a scope by two routes. An Owner or a Claude Tag admin can put the plugin in a bundle, which then applies in the places chosen for it, or attach the plugin directly to all of Slack, a workspace, or a channel.